# How the certificate option changes an MCP tunnel setup rerun

Whether setup runs on a Claude Enterprise MCP tunnel install, and which command starts it, depends on where the certificates come from. Rerun setup only when a step or fix calls for it; research preview tunnels need release 3.0.0 or later.

## Your own server certificate

Setup doesn't run at all. Installs deployed with `kubectl apply` require this option, so setup never runs for them.

## Your own certificate authority (CA)

| Tool | What to do |
|---|---|
| Helm | Unless the first install or an upgrade failed, leave the release installed, apply the change, and add `--set setup.force=true` after `-f values.yaml`. |
| Argo CD | Set `setup.skip: false`, start a full sync, then set `setup.skip` back to `true`. |
| Docker Compose | On the first host, setup needs no token, so run `docker compose run --rm -T setup`. If you got a new setup token, use the prompting command that passes `API_TOKEN`. |

## When setup needs a token

Setup needs a setup token for work such as adding its CA to the tunnel. If that token is missing or setup failed with it, ask an Owner (Owner or Primary Owner) to create one for the same tunnel under **Setup tokens** on the tunnel's page in claude.ai. A new token that fails the same way is a case for your Anthropic account team.

## What to preserve whenever setup runs

Setup keeps a CA that it finds stored. The `mcp-tunnel` Secret on Helm and Argo CD, and the `data/` directory on Docker Compose, can hold a CA that is already on the tunnel, so keep them. `data/` is also where Docker Compose setup writes its CA and the proxy's server certificate.